`work_secret` is the `handle_item()` argument that carries a work item's per-session secret in the Python SDK for self-hosted Claude Managed Agents workers (beta). TypeScript calls it `workSecret` and Go calls it `WorkSecret`. The method needs this secret to mount the session's memory stores. A handler that claims items itself must supply it, whereas a worker polling with `run()` (Go: `Run()`) already has it.

```python
await client.beta.environments.work.worker(workdir="/workspace").handle_item(
    work_id=work.id,
    environment_id=environment_id,
    session_id=work.data.id,
    environment_key=environment_key,
    work_secret=work.secret,
)
```